`POST /v1/user_profiles` creates a user profile, a record of one end customer to which Claude requests can be attributed, and returns a `uprof_` ID. This endpoint and the rest of `/v1/user_profiles` are absent from Amazon Bedrock, Vertex AI and Microsoft Foundry. Applications that send their traffic through one of those platforms therefore create their profiles in a Claude API organization. Bedrock and Vertex AI applications have a second choice: an organization on Claude Platform on AWS works for them too.